**Rolling out Claude Desktop across a fleet**

An IT team that wants to push Claude Desktop to many computers can use its enterprise deployment tools, and the package depends on the operating system. Windows machines get the app as an MSIX package, for which silent installation is one of the enterprise deployment options. Macs get it through the organization's mobile device management (MDM) tool, using the `.pkg` installer.